Silence from Anthropic doesn't rule out a key problem on Claude Platform, because nobody is notified when a key management service can't be reached. A message usually does go out when the key is revoked or disabled, addressed to members able to manage encryption keys. The exceptions are Claude Models on Google Cloud (Anthropic managed) and Claude Platform on AWS, where whoever completed the organization's setup is the usual recipient. This applies to the customer-managed key (CMEK), available through Enterprise Data Controls or the beta Enterprise Frontier Safeguards.